**List User Profiles on Claude Platform on AWS**

On Claude Platform on AWS, List User Profiles is reached at `https://aws-external-anthropic.$AWS_REGION.api.aws/v1/user_profiles`. The request is signed with AWS SigV4 through curl's `--aws-sigv4` option, with the access key ID and secret key given to `--user`. It also sends the session token in `x-amz-security-token`, the workspace in `anthropic-workspace-id`, and `anthropic-version: 2026-10-21`.

```bash
curl https://aws-external-anthropic.$AWS_REGION.api.aws/v1/user_profiles \
    -H 'anthropic-version: 2026-10-21' \
    --aws-sigv4 "aws:amz:$AWS_REGION:aws-external-anthropic" \
    --user "$AWS_ACCESS_KEY_ID:$AWS_SECRET_ACCESS_KEY" \
    -H "x-amz-security-token: $AWS_SESSION_TOKEN" \
    -H "anthropic-workspace-id: $ANTHROPIC_AWS_WORKSPACE_ID"
```